An unfamiliar binding for Claude Managed Agents (beta) in Rust should be checked, not guessed: the `anthropic` crate's `api.md` and its code give the precise names. Knowing the layout narrows the search, since types are grouped by the resource that uses them. Code that works with vaults calls `client.beta().vaults()`, so its imports come from `anthropic::types::beta::vaults`. By the same rule, a cloud configuration for an environment is found in the environments module, and a permission policy for an agent's tools is found in the agents module:

```rust
use anthropic::types::beta::environments::BetaCloudConfigParams;
use anthropic::types::beta::agents::BetaManagedAgentsPermissionPolicy;
```